About 90 days is a common refresh token lifetime for some of Zoom's user-based flows, but it is not fixed, and the partner-built Zoom plugin for Claude warns in its OAuth guide that the number should be handled as behavior that can change. The same guide gives a plain figure for the access token, which is 1 hour. Both statements describe User Authorization OAuth, the Zoom flow with grant type `authorization_code`.